The Microsoft 365 connector needs no setup in Claude on the Free, Pro, Max, and Ultra plans. Two requirements on the Microsoft side remain for connecting a work or school account. A Microsoft Entra Global Administrator must approve the connector for the tenant, which is the organization in Microsoft Entra, and each person who connects needs an active Microsoft 365 account in that same tenant.